An ecologist sends her Claude Science chat to a collaborator at another university. The collaborator writes back that he can read the whole discussion of the species model, but the map figure and the results table won't open. She suspects a broken link.

The link is working as designed. People outside the sharer's organization can read the messages of a shared Claude Science chat but can't open its figures, tables, or other files. The same limit applies to anyone she shares with from an individual plan, whoever they are.

Interactive viewing of results in a shared chat is for teammates in the same Team or Enterprise organization, on a computer. For the outside collaborator, the shared chat conveys the written exchange only.